**Workflow run pricing in Claude Managed Agents**

A workflow run in Claude Managed Agents (beta) is the execution of one workflow, a program that an agent writes to run many other agents and combine their results. A run carries no price of its own. The tokens that its agents use are billed the same way as the session's other tokens, at the rates of whichever model each agent uses. The model requests that a run makes also count toward the session's budget, so a run draws on the same budget as the rest of the session.